# Worked Example: Moving an Agent from Local Git to GitHub

A developer has a Claude Agent SDK agent in Python that summarizes local history through the Git MCP (Model Context Protocol) server. The next request is to look up the `anthropics/claude-agent-sdk-python` repository on GitHub. The Git server is meant for local Git operations, so this job belongs to the official GitHub MCP server, the choice for full platform integration and for automating GitHub workflows that would take multiple manual steps.

With Docker running and `GITHUB_TOKEN` set in `.env`, the Claude Cookbook pattern stays the same: open a `ClaudeSDKClient` with `ClaudeAgentOptions`, call `query`, then iterate over `receive_response()`.

```python
import os
from dotenv import load_dotenv
from claude_agent_sdk import ClaudeAgentOptions, ClaudeSDKClient

load_dotenv(override=True)
github_mcp = {
    "github": {
        "command": "docker",
        "args": ["run", "-i", "--rm", "-e", "GITHUB_PERSONAL_ACCESS_TOKEN",
                 "ghcr.io/github/github-mcp-server"],
        "env": {"GITHUB_PERSONAL_ACCESS_TOKEN": os.environ.get("GITHUB_TOKEN")},
    }
}

messages = []
async with ClaudeSDKClient(
    options=ClaudeAgentOptions(
        model="claude-opus-5-5",
        mcp_servers=github_mcp,
        allowed_tools=["mcp__github"],
        disallowed_tools=["Bash", "Agent", "WebSearch", "WebFetch"],
        permission_mode="acceptEdits",
        setting_sources=[],
    )
) as agent:
    await agent.query(
        "Search for the anthropics/claude-agent-sdk-python repository and give me a few key facts about it."
    )
    async for msg in agent.receive_response():
        messages.append(msg)

print(messages[-1].result)
```

Only two options differ from the Git version, which used `mcp_servers=git_mcp` and `allowed_tools=["mcp__git"]`. The model, the disallowed tools, the permission mode and `setting_sources` carry over unchanged, and the final answer still comes from the `.result` attribute of the last message.

In the Cookbook run, `claude-opus-5-5` called `mcp__github__search_repositories`. That name follows the SDK's `mcp__<server>__<tool>` form, where `github` is the key used in the dictionary.